An associate at a law firm juggles copyright work for several clients and wonders how the drafting tool knows which client's file today's request belongs to.

In the ip-legal plugin of Anthropic's anthropics/claude-for-legal repository, the `/ip-legal:takedown` skill tells Claude to check the `## Matter workspaces` setting in the practice profile, the plugin's `CLAUDE.md` configuration file. If `Enabled` is `✗`, the in-house default, the step is skipped. If workspaces are enabled and no matter is active, Claude is to ask: "Which matter is this for? Run `/ip-legal:matter-workspace switch <slug>` or say `practice-level`."

The associate's firm has workspaces turned on, so he has two possible replies. He can switch to a client's matter, replacing `<slug>` with that matter's slug, and outputs go to its folder. Or he can say `practice-level` to work outside any single matter.